# Code review: a coverage metric built on Security posture ratings

A pull request adds this Python helper to a dashboard. It takes the controls returned by the Compliance API endpoint for current Security posture results. Security posture is the claude.ai page that compares an organization's Claude settings with Anthropic's recommended security controls.

```python
def implemented_share(controls):
    passed = [c for c in controls if c["rating"] == "passed"]
    return len(passed) / len(controls)
```

**The name overstates the number.** An attestation is a person's recorded statement about a control. An `accepted_risk` attestation in effect makes an automatic or manual control `passed` although the control is not in place. The function counts passes, not implemented controls.

**The denominator mixes four results.** Besides `passed` and `failed`, `rating` can be `not_attested` (a manual control with no attestation in effect) or `descriptive` (not rated, even when attested). Information-only controls, and controls that do not apply or could not be read, are `descriptive`.

**Some failures will surprise viewers.** When an automatic control is attested as `completed` while its check fails, the response says `failed`. A tooltip should explain this.

**Key rows on `id`.** A control has a display name and an identifier, and the identifier is the same for every organization, which suits cross-organization reports.

Suggested replacement:

```python
from collections import Counter

def rating_counts(controls):
    return Counter(c["rating"] for c in controls)

def ratings_by_id(controls):
    return {c["id"]: c["rating"] for c in controls}
```

**Before merging,** confirm that the Compliance API is enabled. It lets tools read current results and also the changes that the page records; this helper sees only current results, because the endpoint returns no history.